**Q: Surely one browser login to `ant` unlocks every Claude Console workspace I belong to? I can't find the option that lists them all.**

It doesn't. A token from an interactive `ant auth login` is scoped to one workspace at most. To work in several, give each workspace its own named profile, which is where the `ant` CLI stores a sign-in:

```bash
ant auth login --profile other-ws
ant profile activate default
```

During the first command, pick the other workspace in the browser, or add `--workspace-id` with its `wrkspc_01...` ID to skip the picker. The second command matters because signing in with a named profile makes that profile active. Without it, later commands that name no profile would use `other-ws` instead of `default`. Confirm the result with `ant auth status`.